Effort is the main control over adaptive thinking, the Claude Platform feature in which Claude determines per request whether to think and for how long. Each effort level alters both the frequency and the depth of Claude's thinking. Set it first, and add prompt guidance afterward if the amount of thinking is still wrong. No level, however high, guarantees that a response will contain a thinking block.